The notice `could not be resumed` in a backgrounded Claude Code conversation means a run that was active when you backgrounded the session has not picked up again. Ask Claude to relaunch it, and approve the relaunch if Claude Code requests approval. Unlike background shell commands, which simply keep running after `/background`, this kind of work proceeds only when Claude starts it again in the background session. The work that behaves this way is a dynamic workflow. Background sessions are managed from agent view, which is in research preview.